To read what was said in a Claude Enterprise chat on claude.ai, listing chats isn't enough, because the Compliance API's List chats response carries only metadata. The conversation comes back in an array named `chat_messages`, ordered by each message's `created_at`. Chat-level fields accompany it: `id`, `name`, `href`, `model`, `user`, `tags`, `project_id`, `organization_uuid`, and the timestamps `created_at`, `updated_at` and `deleted_at`. The endpoint that returns both parts is Get chat messages, at `GET /v1/compliance/apps/chats/{chat_id}/messages`.